**Q: Two plugins, one list call, and my script can update only one. What in the Claude Enterprise Plugins API response explains the difference?**

Check `owner.type`, which says whose marketplace (container of plugins) the plugin lives in.

With `organization`, the plugin is in a marketplace your organization owns, and the API can manage it. The exception is a marketplace synchronized from Git, whose plugins can't receive uploads or be deleted through the API. Installation settings decide who can use an organization-owned plugin.

With `user`, the plugin sits in one member's personal marketplace, and its shares decide who can use it.

This Python SDK call lists only the organization-owned plugins:

```python
client = anthropic.Anthropic()

plugins = client.organization.plugins.list(owner_type="organization", limit=20)
for plugin in plugins:
    print(f"{plugin.id}: {plugin.name}")
```